**Effect of changing the workspace default geography**

If a workspace's default inference geography is changed, Claude Managed Agents agents without a pin pick up the new default on the model requests served afterward. That happens because the default is applied request by request, at serving time. Two requests from the same unpinned agent can thus follow different defaults when the change falls between them. An agent behaves this way when its `model` object contains no `inference_geo` value.